**`ref` and `commit_sha` in a validation report**

`ref` and `commit_sha` identify what was read during a plugin marketplace validation in the Claude Enterprise Plugins API. `ref` gives the name of the branch that was read. It is `null` in three cases: no branch was named and the default branch was read, a commit SHA was supplied, or an archive was uploaded. `commit_sha` gives the commit that was validated. For an archive downloaded from a Git host, it is the commit the host recorded in the ZIP file's comment field, if there is one, and it is not verified.